**A colleague told me to set `invocationMode` on my MCP tool to make it async. Was that part of the tasks SEP?**

No, that field belonged to a rejected predecessor. Proposal #1391 was an earlier version of SEP-1686, the Model Context Protocol (MCP) tasks proposal created 2025-10-20, and it dealt only with tool calls. It would have put an `invocationMode` field on tool definitions to mark each tool as synchronous, asynchronous or both. It also called for dedicated fields in tool call requests and responses, along with server-side capability declarations for async execution.

That approach was dropped in favor of a general task primitive, which augments any request so its status and result can be queried later. SEP-1686 is itself now a historical record, so look to the current MCP specification for what to implement.